An event-ticketing company is deciding who should sign Anthropic's agreement on behalf of all its Claude organizations. Its infrastructure lead administers both organizations on the Claude API but has no admin role in a third, which runs on Microsoft Foundry. All three are linked in the Verification Portal.

The agreement is the Platform Zero Data Retention terms, which linked organizations accept once, in an organization on the Claude API. Whoever accepts must be an admin of each linked organization, with three exceptions: organizations on Claude Platform on AWS, on Claude Models on Google Cloud (Anthropic managed), or on Microsoft Foundry.

The infrastructure lead therefore qualifies, since the only organization they don't administer falls under an exception. Had they lacked the admin role in either Claude API organization, they would not meet the requirement, and someone who administers both would have to accept.